An operations analyst must produce a report with a title, body text and a second page, and he doesn't want to place each line by coordinates. Anthropic's `pdf` skill (anthropics/skills repository) builds multi-page PDFs with `reportlab.platypus`, where content is appended in order to a list called `story`.

```python
from reportlab.lib.pagesizes import letter
from reportlab.platypus import SimpleDocTemplate, Paragraph, Spacer, PageBreak
from reportlab.lib.styles import getSampleStyleSheet

doc = SimpleDocTemplate("report.pdf", pagesize=letter)
styles = getSampleStyleSheet()
story = []

story.append(Paragraph("Report Title", styles['Title']))
story.append(Spacer(1, 12))
story.append(Paragraph("This is the body of the report. " * 20, styles['Normal']))
story.append(PageBreak())
story.append(Paragraph("Page 2", styles['Heading1']))

doc.build(story)
```

`SimpleDocTemplate` names the output file. `getSampleStyleSheet()`, from `reportlab.lib.styles`, supplies styles such as 'Title', 'Normal' and 'Heading1'. `Paragraph`, `Spacer` and `PageBreak` objects fill the list, and `doc.build(story)` produces the PDF.